Ahrefs Skills - Automations.app is a plugin listed in the Claude marketplace on claude.com. It provides twelve Agent Skills, all of them read-only, for SEO (search engine optimization) research with Ahrefs. According to its listing, the skills cover Site Explorer, Keywords Explorer, Site Audit, Rank Tracker, backlink analysis, content gaps, and reporting.